**Decision guide: which route to the Claude API fits you?**

Two routes are worth knowing when someone asks how to reach the Claude API. The choice depends on who is asking and why.

**You are an alignment researcher, and you want the API for AI alignment research.** Read about the External Researcher Access Program. It is the route intended for alignment researchers whose interest in the API is AI alignment research. For example, a researcher who studies alignment and wants to use the Claude API in that work matches this description.

**You are an organization that wants to build with the API.** Create a Claude Console account, keeping in mind that API access falls under the Commercial Terms of Service. The Console then covers these needs:

- If you need an API key, create it in the Console.
- If you need billing in place, set it up in the Console.
- If you want to experiment with Claude, open the Workbench in the Console.
- If more people should be part of the work, add them as users to your team in the Console.

The last item answers a common planning question for groups. Suppose a startup founder creates the account and then hires an engineer to help with the integration. The founder brings that engineer onto the organization's team from within the Claude Console, the same place where keys and billing are set up.